Listing an organization's invites through the Claude API can be adjusted in three ways. To filter, use `email` for the recipient's address, `roles[]` for the role and `statuses[]` for the invite status. To choose how many items a page holds, use `limit`. To move between pages, use `after_id` or `before_id`. Together these are the six query parameters of List Invites (`GET /v1/organizations/invites`, in the beta organization API), and each one is optional.